# Code review: permission rules for terminal and tab access in the Claude Code VS Code extension

A developer using the Claude Code VS Code extension (2.1.339 or later) wants an approval prompt before Claude reads the integrated terminal, and wants Claude unable to list editor tabs. The proposed `~/.claude/settings.json` is:

```json
{
  "permissions": {
    "ask": ["mcp__claude-vscode__getOpenEditors"],
    "deny": ["mcp__claude-vscode__getTerminalCommands"]
  }
}
```

**Comment 1: the tools are swapped.** An `ask` rule makes Claude ask before using a tool, and a `deny` rule turns the tool off. `getTerminalCommands` is the tool that delivers recent commands started in a workspace folder, from terminals still open, along with exit codes and the tail of their output. `getOpenEditors` delivers workspace file paths from the tabs, the visible line numbers, and which files are unsaved. The intended behavior needs this:

```json
{
  "permissions": {
    "ask": ["mcp__claude-vscode__getTerminalCommands"],
    "deny": ["mcp__claude-vscode__getOpenEditors"]
  }
}
```

**Comment 2: keep the `ask` rule if `Read` rules hide files.** Terminal text is not filtered by `Read` rules, by hooks on the `Read` tool, or by the sandbox.

**Comment 3: the active file is unaffected.** The active file and the selection reach Claude separately from both tools and have to be kept out of messages separately.

**Comment 4: the location is valid.** Editing `~/.claude/settings.json` is one way to add a rule; typing `/` in the prompt box and selecting **Permissions** is the other. The extension reads rules from the same places as the Claude Code CLI: user, project, and local settings files, plus the organization's managed settings.